**Worked example: checking a data center plan with `/compliance-check`**

The `compliance-check` skill in Anthropic's Legal Productivity Plugin (repository anthropics/knowledge-work-plugins) is intended for features that touch personal data, for product or marketing proposals with regulatory implications, and for finding the approvals and jurisdictional requirements that apply before work proceeds. Its usage line is `/compliance-check $ARGUMENTS`, and the argument hint reads "<action or initiative to check>". One of the skill's sample descriptions fills that argument as follows:

```
/compliance-check We need to process EU customer data in our US data center
```

The output template includes this Requirements table:

```markdown
### Requirements
| # | Requirement | Status | Action Needed |
|---|---|---|---|
| 1 | [Requirement] | [Met / Not Met / Unknown] | [What to do] |
```

Several entries in the skill's overview of the General Data Protection Regulation (GDPR) bear on such a plan. Transfers outside the EEA need appropriate safeguards (SCCs, adequacy decisions, BCRs). Every processing activity needs an identified, documented lawful basis: consent, contract, legitimate interest, legal obligation, vital interest or public task. Article 30 records of processing activities must be maintained. Managing cross-border data transfer mechanisms is also among the common touchpoints that the skill lists for in-house legal teams.

Ahead of the table, the template places a Summary reading "Proceed", "Proceed with conditions" or "Requires further review", followed by Applicable Regulations and Policies. After the table come Risk Areas (High/Med/Low severity with mitigation), prioritized Recommended Actions, Approvals Needed and Further Review Recommended, which covers areas where outside counsel or specialist review is advised. The result is not legal advice and should be reviewed by qualified legal professionals.